**We call Claude three ways: live Messages API, batch processing, and Managed Agents. Where can the refusal-retry discount be used?**

Only on the first of those. The discount you mean is fallback credit, a beta feature (header `fallback-credit-2026-07-01`) in which a refusal returns a token and a retry on another model redeems it, so that previously cached content is billed at the read price.

Batch processing stays out of it in both directions: a refused batch request returns no token, and a batch request can't redeem one that you got elsewhere. Managed Agents doesn't offer fallback credit at all, so a refused turn there is handled with the general refusals-and-fallback guidance. Build your token handling into the live Messages API path, on the select models that support the beta, and leave it out of the other two.